Comparing values of different types can make a SQL query fail, and the remedy is an explicit cast rather than leaving the types as they are. A column can be converted to a date with the double-colon form or with the `CAST` function:

```sql
col::DATE
CAST(col AS DATE)
```

Both examples appear under "Type mismatches" in the error-handling checklist of `sql-queries`, the SQL-writing skill for Claude in the Data Analyst plugin published at anthropics/knowledge-work-plugins.